**Quest text that must pass the lore check**

A tabletop role-playing publisher generates quest descriptions and has a second agent compare them with the setting's lore. The developer's script resubmits rejected drafts in a loop and once ran all night on a quest that never passed.

A workflow in Claude Managed Agents (beta), a program that the session's agent writes to run many agents, can hold this loop itself. Inside a phase, which is a named stage of the run, the program can repeat work, and it can choose its next step from what an agent returned. A draft can be revised until a review passes or until a set number of rounds is used up.

The publisher describes both exits to the agent: "Revise each quest until the lore review passes, for at most four rounds." The reviewer's result then determines whether the program orders another revision.